**Design note: prototyping form transcription with Claude**

**Goal.** Turn images of completed report forms into text. The forms have typed labels and handwritten entries, a mix that is common in insurance and report documents.

**Why Claude.** Claude's vision capability reads unstructured text and information in images and PDFs and produces structured text. The Claude Cookbook recipe "How to transcribe documents with Claude" (published March 3, 2024) includes a close match for our case. It sent a vehicle incident report form to `claude-opus-5-5` with the prompt "Transcribe this form exactly." The output kept headings such as PERSON INVOLVED and INJURIES, the filled-in values, and blank lines for empty fields. Checked boxes appeared as ■ and unchecked boxes as □:

```
Location: Corner of 2nd and 3rd

Was anyone injured? □ Yes ■ No
```

**Environment.** The prototype is a notebook using the Anthropic Python SDK, set up the way the recipe is. It installs `anthropic` and `IPython`, imports `base64` for encoding image files, creates one client, and keeps the model name in a constant.

```python
%pip install anthropic IPython

import base64
from anthropic import Anthropic

client = Anthropic()
MODEL_NAME = "claude-opus-5-5"
```

**Reading replies.** The object returned by `client.messages.create` has a `content` list of typed blocks, and the first of them may be a thinking block. Indexing by position is therefore ruled out. Every call goes through one helper that collects only the blocks whose type is `"text"`.

```python
def get_response_text(response):
    return "".join(block.text for block in response.content if block.type == "text")
```